A wedding planning platform's setup script halts whenever any call fails. On its second run, it stopped at the step that lets Claude reach the venue directory, and the developer began drafting a slightly different rule just to get a success response.

No extra rule is required. The step adds a domain entry, a Bundle's allow or block rule for hosts, through the Claude Tag API (beta, available only to Claude Enterprise organizations). Status `409` with `domain_already_exists` on an add request means the Bundle holds an entry with the same `match` and `action`. That entry has the same effect, so the script can use it, taking its ID from `error.details.domain_id`, and continue. This shortcut is for add requests only: after a refused update, the targeted entry keeps its earlier behavior.